Some scheduling puzzles in a factory planner's workload are trivial and others need careful reasoning. Her prompts beg the model to "work through it slowly," and she wants a real setting.

The Claude API's `thinking` parameter configures Claude's thinking. With adaptive thinking, Claude decides when and how much to think:

```json
{"thinking": {"type": "adaptive"}}
```

With manual extended thinking, she sets a `budget_tokens` of at least 1,024:

```json
{"thinking": {"type": "enabled", "budget_tokens": 2048}}
```

Thinking tokens count toward `max_tokens`, the cap on tokens generated, so that limit has to cover both the thinking and the answer. Which `type` values are accepted, and what happens when `thinking` is omitted, depend on the model, so she confirms both for the model she uses. The parameter also appears in a beta Message Batch request's `params`.